Olu manages projects and regularly needs a plan tidied up. He would rather pick a task from a list than write long instructions, and he isn't sure whether he also has to paste in the whole plan. His team has a Model Context Protocol (MCP) client connected to a server that defines a prompt called "format".

An MCP prompt is a predefined set of user and assistant messages, and using one follows four steps:

1. Olu selects a prompt, such as "format".
2. The system asks him for the required arguments, such as which document to format.
3. The prompt is sent to Claude with his values interpolated into it.
4. Claude can then use tools to fetch additional data and complete the task.

Olu's part covers the first two steps. Because Claude can fetch additional data through tools, choosing the task and naming the document is how he begins.